**Layered safeguards for AI coding agents at Block**

Block, the company behind Square and Cash App, protects its codebase from agent mistakes with several kinds of control. Bradley Axen, Block's Head of AI Capabilities, described them in an interview with Anthropic published October 8, 2026.

The strictest controls are guarantees enforced by people. Axen said some things are so critical that they need guarantees, and that Block is "not ready to let LLMs loose on our codebase." Merges to main and deploys to production are always left to people, along with related changes such as feature flags. An agent may write a code change, but the change has to pass Block's security checks, and two humans then have to approve the deploy. According to Axen, this dual-approval layer makes it impossible for an LLM to push such changes on its own.

A second kind of control runs without the model. Block tries to get as much as possible out of the model loop, so many of its security guardrails are cheap, efficient checks built into the interfaces people use to do their work. Some are as simple as a regex, and smaller classifiers are increasingly part of the picture.

The third kind comes with the model itself. For everyday actions that Block deliberately allows models to take, Axen called the model's built-in safeguards really critical. He used the term for two things together: the way Claude Fable and other frontier models are tuned not to take part in dangerous activities, and Anthropic's own safety classifiers.